**Our backend calls Claude from a few subnets, some IPv6. Can I restrict our org to those ranges, and how many entries do I get?**

You can. On November 5, 2026, the Claude Console added an organization IP allowlist in beta. It accepted IPv4 and IPv6 addresses or CIDR ranges (the notation for a block of addresses), up to 1,000 per organization, so each subnet can go in as a range.

Once the list was set up, requests to covered services from addresses not on it were refused, which limits where a leaked API key can be used. The restriction applied to covered services, so check the IP allowlisting guide for what's included. Add every address your legitimate traffic comes from, because anything missing gets refused too.